`start_block_index` is 0-based and `end_block_index` is exclusive in the `search_result_location` citations returned by the Claude Messages API. Both point into the `content` array of a `search_result` block, which is content you supply for citation. A citation covering only the second text block therefore reads 1 and 2, and its `cited_text` is that one block's text:

```json
{
  "type": "search_result_location",
  "cited_text": "Rate Limits: The API allows 1000 requests per hour per key.",
  "source": "https://docs.company.com/api-guide",
  "title": "API Documentation",
  "search_result_index": 0,
  "start_block_index": 1,
  "end_block_index": 2
}
```